**From a typed question to a displayed answer**

A question entered in the TypeScript chatbot of the Model Context Protocol (MCP) "Build an MCP client" tutorial may pass between Claude and the server several times. It first joins the conversation history, which goes to Claude together with descriptions of the server's tools. The choice of tools belongs to Claude, and it may use none. Running them is the client's job: it calls the MCP server and sends back what comes out. Claude can then request more tools or reply in natural language, which the user sees. The ceiling on those repeated rounds is the constant `MAX_TOOL_TURNS`.